A friction point or missing instruction found while testing the `launch-your-agent` Claude Code skill gets logged, and the fix goes into the repo copy of SKILL.md and its references first. Only afterwards is that copy re-synced to the installed location, `~/.claude/skills/`. These steps come from the CLAUDE.md file of the anthropics/launch-your-agent repository, which holds neither test-run logs nor outstanding follow-ups. It assigns both to an untracked file, `CLAUDE.local.md`.